An Owner who trials Inference hooks on a few roles in Claude Enterprise won't see their own requests reach the AI security server, even after being assigned one of those roles. During such a trial, inspection covers only members who hold a selected role and are set to **Custom roles**, so people set to **User**, **Owner** or **Primary owner** fall outside it. This is how **Only selected roles** behaves. It is the **Inspect** value that you choose, along with the roles, after turning on **Limit by role**.